"A good report" gives a grader nothing definite to check, which makes it a poor criterion for a Claude Managed Agents job. Rewritten as something explicit and independently gradeable, like "a CSV with a numeric `price` column per SKU", it can go into a rubric. The harness then grades the deliverable and iterates against that rubric. This way of starting a session is called an outcome, the default kickoff whenever the job yields a single checkable artifact, report, PR or dataset.